**Questions developers ask about the Managed Agents advisor**

*What does the advisor give my agent?*
In Claude Managed Agents (beta), a session can hold several threads, each a context-isolated event stream with its own conversation history. The advisor is a model that the session's primary thread can consult in the middle of a turn for strategic guidance: planning an approach, getting unstuck, or reviewing work before finishing. You turn it on with the `advisor` member of the agent's `multiagent` block: `{"type": "enabled", "model": "<model id>"}`.

*Do I need subagents first?*
No. The advisor works with a roster (the agents a coordinator can delegate to) and works without one.

*Where does it go among my predefined agents?*
Nowhere. It never appears as an entry in `subagents.predefined_agents` or in `workflows.predefined_agents`. It is its own member of the `multiagent` block.

*Can my coordinator message it like any other worker?*
It cannot. The coordinator's `list_agents` tool does not show the advisor, and `send_to_agent` cannot reach it.

*Can a subagent that is stuck ask the advisor for help?*
Roster agents cannot consult it. The primary thread is the only one that can.

*How do I cap the number of consultations or the length of the advice?*
The member has no setting for either. Its two fields, `type` and `model`, are the only ones, so `max_uses`, `max_tokens` and `caching` do not exist here.

*Is this the same thing as `advisor_20260301`?*
That identifier names the advisor as a server tool on the Messages API. The Managed Agents surface is configured and delivered differently: besides lacking those three fields, it sends advice through thread events instead of `advisor_tool_result` blocks.